Lena manages a yoga studio and paid several thousand dollars for services to a cleaning company whose invoices end in "Inc." A friend told her incorporated vendors don't need a contractor form, and she asks Claude to leave the company off.

The tax-season-organizer skill in Anthropic's small-business plugin agrees with the general point: corporations, meaning an Inc., a Corp., or an LLC taxed as a C or S corp, generally do not need a 1099-NEC. Its guardrail, though, reads "Corporation exemption is a judgment call. Note it; don't auto-exclude."

Claude therefore keeps the cleaning company in the 1099 prep, notes that it appears to be a corporation, and flags it for the accountant's confirmation. Lena's accountant decides whether the exemption applies.